**PubMed connector for Claude: how many tools, and what are the exact names?**

Seven. The PubMed connector, which lets Claude search biomedical literature from PubMed, lists these tools on its Claude marketplace page:

- `search_articles`
- `get_article_metadata`
- `find_related_articles`
- `lookup_article_by_citation`
- `convert_article_ids`
- `get_full_text_article`
- `get_copyright_status`

Three of the seven names begin with `get_`, and the remaining four begin with `search_`, `find_`, `lookup_` and `convert_`. The connector as a whole provides access to PubMed's biomedical citations and to the full-text archive of PubMed Central (PMC), with full-text content accessible when an article is available in PMC.